A support lead rereading old help desk tickets notices a pattern she can't explain. Claude Code exited with `Unable to read managed policy settings.` for some engineers and not others, and one ticket traced it to a file permission.

The Claude Code version accounts for both. The message appears at startup when a source of managed settings, the policies an organization deploys, exists but can't be read and no other admin source supplies a policy. Before v2.1.285, only sessions signed in with claude.ai or Claude Console credentials exited with it. In those versions, a read that the operating system denied produced the exit too.

From v2.1.285, the exit isn't limited to those sign-ins. A denied read, such as on a root-only file, no longer produces it: the session starts without that source's policies.